Any spreadsheet a user can open can be read, changed and deleted by Claude when it has Google's Sheets permission. Apart from that, Claude can read the file where it was opened, the text, cells or slides selected there, and connectors enabled by the organization. It reaches nothing the user cannot already reach, because its access follows the user's existing Google sharing permissions. These are the access terms of Claude for Google Workspace, a beta add-on.